A dental hygienist wants to text someone a plain question about her spending and have it handled, instead of opening another budgeting screen after a long shift. She has heard her finance app is building an assistant like that and wonders whether she can use it yet.

The assistant is Rowan, Rocket Money's personal finance agent, built on Claude and reached by text message. When Anthropic published its customer case study on Rocket Money, Rowan had already run a beta and was beginning a phased private rollout, meaning access was opening in stages rather than to everyone at once. The first stage went to Rowan's first paying users, and Rocket Money planned to expand access through the second half of the year. At that point, being a Rocket Money user did not by itself mean having Rowan.